**Q: When is it worth disabling individual MCP tools rather than leaving a server wide open to Claude?**

Two situations call for it. One is a read-only assistant, and the other is an application where you want a human confirmation step before state changes. In both, the recommended approach with the MCP connector (beta) in the Messages API is to denylist the write or destructive tools.

A denylist lives in the `mcp_toolset`, the `tools` entry that configures one server's tools. Name each unwanted tool in `configs` and set `"enabled": false`:

```json
{
  "type": "mcp_toolset",
  "mcp_server_name": "google-calendar-mcp",
  "configs": {
    "delete_all_events": {"enabled": false},
    "share_calendar_publicly": {"enabled": false}
  }
}
```

Tools that you don't list remain enabled, so a read-only assistant has to list every tool that writes.